A technical writer, Adaeze, rewrote three paragraphs of setup instructions and wants to send them to Anthropic's claude-tag-plugins repository. She wrote no code and only changed an existing file, so she wonders whether the legal terms apply to her at all.

They do, given how the project's Individual Contributor License Agreement (CLA) v2.2 defines a "Contribution". The term means any original work of authorship, including any modifications or additions to an existing work, that is intentionally submitted to Anthropic for inclusion in, or documentation of, any of the products Anthropic owns or manages. The agreement calls those products the "Work".

Her rewrite fits on two counts: it modifies an existing work, and it is offered as documentation. The definition also requires intent, so it covers what she intentionally submits for inclusion or documentation.